**Decision guide: leaving things out of Claude Code's context**

Claude Code 2.1.271, released September 14, 2026, added several ways to keep material out of what Claude receives. The right one depends on what should be excluded.

**The file open in VS Code.** Turn off Attach Open File, a setting that the release added to the VS Code extension. With it off, the open file was no longer added to messages. The setting did not cover selections: selected text was still attached.

**A selection made in the IDE.** Remove it from the prompt. The release changed the IDE selection indicator to a pill that looks like `[⧉ …]` and wraps with the text, where the earlier indicator squeezed multi-line prompts. Deleting the pill with Backspace left the selection out.

**CLAUDE.md instructions, for one subagent.** Use `omitClaudeMd`. It was added to agent frontmatter and to the JSON passed with `--agents`, and it applied to both custom and plugin subagents. A subagent with this option ran without the user, project and local CLAUDE.md files.

**Managed policy files.** `omitClaudeMd` is not the tool for this case. Managed policy files still loaded for subagents that used the option.

For changes to Claude Code's own settings, the same version made the `/config` panel usable with a mouse in fullscreen mode. The wheel scrolled the list of settings, clicking a setting's value changed it, and the row beneath the pointer was highlighted.